Two unrelated habits live in a conference-scheduling agent. It shrinks its history on the client side during long tool-using runs with Claude, and it connects through Bedrock without anyone remembering where the region gets chosen. The team is planning the `anthropic` Python SDK upgrade from 0.x to 1.x.

Each habit has its own search signal. The string `compaction_control` marks client-side tool-runner compaction. The constructors `AnthropicBedrock(` and `AsyncAnthropicBedrock(` mark Bedrock clients, which may rely on the old region fallback.

```bash
rg -n -F "compaction_control"
rg -n -F -e "AnthropicBedrock(" -e "AsyncAnthropicBedrock("
```

Both signals are tied to a specific feature, so a project that uses neither gets no matches and moves on. This team gets hits from both searches. A Bedrock match is only a candidate: the team checks each client for whether it depends on the fallback.